**Q: I saw a skill called initiating-coverage in Anthropic's financial-services repo. What does it do?**

A: The initiating-coverage skill is part of the equity-research vertical plugin in Anthropic's GitHub repository anthropics/financial-services. It creates institutional-quality equity research initiation reports, meaning reports for first-time coverage of a company. The work is divided into a 5-task workflow:

1. Company research
2. Financial modeling
3. Valuation analysis
4. Chart generation
5. Final report assembly

Each task is executed individually with verified prerequisites and has its own deliverables, such as markdown documents, Excel models, charts or a DOCX report. The repository's README notes that nothing in it constitutes investment advice and that outputs are draft work product for review by a qualified professional.